`claudeCode.initialPermissionMode` is a setting of the Claude Code VS Code extension that pins the permission mode new conversations start in. A permission mode decides which actions Claude takes without asking you. The setting goes in VS Code user or remote settings and takes one of five values: `default`, `manual`, `acceptEdits`, `plan`, or `bypassPermissions`. It doesn't accept `auto`. For conversations that begin in Auto, leave the setting unset and pick **Auto** once from the mode indicator at the bottom of the prompt box.